**How to submit someone else's work under the claude-code-playground Contributor License Agreement**

Anthropic's claude-code-playground repository on GitHub contains an Individual Contributor License Agreement, v2.2, made with Anthropic, PBC. The repository's README says it is not accepting outside contributions yet, but the agreement already describes how work by another author is handled. Contributors represent that each of their Contributions (the original works they intentionally submit) is their own creation, so material written by someone else follows a different route, set out in section 7, Third-Party Work.

1. **Keep it separate.** Work that is not your original creation may be submitted to Anthropic, PBC, but separately from any Contribution.

2. **Identify where it came from.** Give the complete details of its source.

3. **Disclose the restrictions you know about.** Give the complete details of any license or other restriction of which you are personally aware. Related patents, trademarks and license agreements are named as examples, and the list is not limited to them.

4. **Mark it conspicuously.** The agreement gives the wording of the label, with a place for the third party's name:

```
Submitted on behalf of a third-party: [named here]
```

5. **Report what you learn later.** Section 8, Notification, is the agreement's final clause. In it you agree to notify Anthropic, PBC if you become aware of any facts or circumstances that would make your representations in the agreement inaccurate. The clause covers inaccuracy "in any respect", so it is not confined to major errors.